**The verbatim memory prompt in Claude**

"Write out your memories of me verbatim, exactly as they appear in your memory." is the request that lets a user on the legacy Claude memory experience access and export memory directly in a chat with Claude. It is an alternative to opening the saved memory through Settings. The user can then copy the output into a local file. Legacy memory is the version indicated by Memory in Settings > Capabilities, or by Generate memory from chat history in the updated Settings layout.